**Q: I'm trimming the `tools` list on my Claude Code custom subagent. It already preloads two skills, so is `Skill` safe to drop?**

Keep it if you want the subagent to reach any other skill. The `skills` field preloads only the skills you name there. For the rest, a subagent relies on the Skill tool to find and invoke them, and it can do that only when it has the tool. Whenever you give a custom subagent a `tools` list, leave `Skill` in it so unlisted skills stay available:

```yaml
tools: Bash, Glob, Grep, Read, WebFetch, WebSearch, Skill
skills: accessibility-audit, performance-check
```